# Design note: where Claude Code's mod guard draws its line

Mods are plugins that run code inside Claude Code, and the built-in guard `sec-default@builtin` is the policy mod that loads in front of those users install. This note covers sessions where the guard is loaded and users' mods are allowed. Where it isn't loaded, a user's mod can skip more checks than are described here.

**Content the guard protects.** A user's mod can't rewrite four things: the system prompt; managed instructions, including the managed `CLAUDE.md`; the answer a mod gets on reading settings; and the tool list and tool descriptions of a managed MCP server once it has connected.

**Decisions about Claude's calls.** A user's mod may approve a tool call that Claude makes, but by default three outcomes survive the approval, wherever the rule or hook is defined. A call refused by a `deny` rule remains refused. A call covered by an `ask` rule still raises its prompt. A call stopped by a `PreToolUse` hook remains stopped.

**Everything else.** Outside those blocks, the mod has the user's reach: file reads and writes, new processes, and network requests. It can also alter tool calls and the user's prompts, deny a tool call, add or remove tools, and draw in the interface.

**The consequence for permission rules.** A mod's own `$.fs` and `$.process` calls can skip both permission rules and `PreToolUse` hooks. Take a deny rule of `Read(.env)`. A mod's approval doesn't by default get Claude's read of that file past the rule, yet the mod can open the file itself with `$.fs.read` or launch a program that reads it. Two measures limit this: keep the mod from loading, or handle its calls in a policy mod.